Before sending protected health information (PHI) to Claude through Microsoft Foundry, check the exclusions that apply to HIPAA readiness, Anthropic's arrangement for PHI. Even an Azure subscription with the HIPAA configuration enabled has uses that aren't covered. One of them concerns coding sessions: never put PHI into a Claude Code session that runs through Foundry, because HIPAA readiness doesn't extend to Claude Code through Microsoft Foundry.